A network administrator sends all of Claude Code's web traffic through the company's gateway, then finds that the gateway can't read or add headers to encrypted requests. That result is expected with the system-wide method he used:

```bash
export HTTP_PROXY="http://localhost:8080"
export HTTPS_PROXY="http://localhost:8080"
```

With `HTTP_PROXY` and `HTTPS_PROXY` set, Claude Code and the Agent SDK route HTTP traffic through the proxy. For HTTPS, the proxy creates an encrypted CONNECT tunnel, so it cannot see or modify request contents without TLS interception.

He has two ways forward. For sampling requests to the Claude API, `ANTHROPIC_BASE_URL` delivers plaintext HTTP requests that the proxy can modify. For other HTTPS services, a TLS-terminating proxy can decrypt the traffic, provided its CA certificate is installed in the agent's trust store. Not all programs respect the two variables.